**How do I alter what gets passed to a slash command from a mod? Editing `e.text` in `prompt.submit`?**

Use a different event. A Claude Code mod changes a `/command`'s arguments in a `command.run` hook by returning `next({ ...e, args: newArgs })`, where `newArgs` is your replacement value.

Then look at any `prompt.submit` hook you have that rewrites `text`, and make it leave commands alone. The field `e.command` is set when the prompt is a command, and it requires Claude Code v2.1.299 or later:

```javascript
on('prompt.submit', async ($, e, next) => {
  if (e.command) return next(e)
  return next({ ...e, text: e.text.trim() })
})
```

This hook passes commands through untouched and trims only the other prompts.